**Mid-conversation tool changes: when they beat tool search**

Mid-conversation tool changes (beta on the Claude API, not available on Claude Sonnet 5) let an application add and remove tools between turns with `tool_addition` and `tool_removal` blocks. They suit cases where the application decides that the tool set has changed and says so explicitly: a mode switch, a newly available resource, or a capability being revoked. The tool search tool addresses a different need, which is Claude discovering what it requires from a large tool library on its own.